One developer might test a prompt in the Claude Console playground in the morning, call the Claude API from an application at noon, and open a Claude Code session in the afternoon. The first two activities can be funded by the API credits included with a Claude Max, Ultra, or Team plan, and the third can't. Claude Managed Agents and the Claude Agent SDK are also on the covered list, while extra usage in the Claude apps is not.